**Q: A tool call just failed with an unexpected invalid-parameters error, but my MCP client's cached tool list hasn't expired. Am I allowed to fetch it again early?**

Yes. Under the Model Context Protocol proposal SEP-2549 (created 2026-04-09, status Final), a client MAY re-fetch before `ttlMs`, the server's time-to-live hint in milliseconds, has expired if it has reason to believe the data changed. Your case is one of the named examples: an unexpected error on a tool call indicating that the parameters were invalid. An error indicating that the method was not found is the other.

Servers are permitted to change a list before its TTL ends, so calling `tools/list` again is reasonable here. Check the current MCP specification for any changes made after SEP-2549 was finalized.